Lucia has just added a new beta call to the Anthropic SDK for Python and tested it on the main client. A teammate asks whether people using the library through the cloud platform clients will see it too.

The repository-specific rules in `REVIEW.md` of anthropics/anthropic-sdk-python cover this case. When a new public method appears on `Messages` or `AsyncMessages` in `src/anthropic/resources/beta/messages/messages.py`, reviewers look for it in two more files:

```
src/anthropic/_cloud_clients/bedrock/_beta_messages.py
src/anthropic/_cloud_clients/vertex/_beta_messages.py
```

If either file does not assign the method, the omission is reported as Important. The rule allows one exception: an endpoint that the platform does not serve may be left off. Lucia therefore assigns her method in both files, skipping one only if that platform doesn't serve the endpoint.